**Which buttons unpause an agent?**

*Sorry for the basic question! I inherited a self-hosted Claude Managed Agents agent that someone paused after a risk detection flag, and I've been told to get it going again.*

Click **Resume**, then confirm with **Resume agent**. Before doing so, check with whoever paused it that two things are finished: the fix has been applied to the agent, and its existing sessions have been updated. The second matters because existing sessions keep the tools that they started with.

After you resume, new sessions can start again. The sandboxes that the pause ended aren't recovered, though. If automatic pause is on, the next risk detection check can also pause the agent again.